The prospect-intake skill in Anthropic's Claude for Financial Advisors plugin has one required input, the prospect's name. It needs the prospect's files as well, yet a request that arrives with no documents attached counts as a normal starting point and is no reason to hold off. The skill begins at Step 1, "Find the Files", where Claude is told to ask the advisor a single question up front: should it look for the prospect's files in connected tools, or would the advisor rather upload them in the chat?